`helm upgrade cma-server ... --wait` can fail during a database restore of self-hosted Claude Managed Agents on Kubernetes even when the servers themselves are ready. The full command, run from the old archive's top directory, is:

```bash
helm upgrade cma-server kubernetes/server/chart --namespace cma-server -f cma-server-values.yaml --wait
```

In that case, look at the environment key of the dispatcher, the component that manages sandboxes. That key might be newer than the backup, and a restore removes environment keys that were created after the backup was taken.